With her browser's developer tools still open from debugging, a front-end developer clicks the user menu on claude.ai and watches a script from another company load. She hasn't asked for help with anything and wonders what triggered it.

Her employer deploys Claude Desktop with the Enterprise Admin Console, under which users get a Claude account only to sign in and receive their settings. What she saw is expected. When a person opens the user menu on claude.ai, the page loads the chat script of Anthropic's support vendor, even if nobody contacts support. Through that script, the vendor receives details such as the person's name, email address, account ID, and role, and the organizations that the person belongs to. Opening the menu is the trigger, so no message has to be sent for the vendor to get these details.